Nadia runs a small web shop and rarely touches scheduling syntax. She asked Claude Code to check her order-export script each weekday morning, saw a string of digits and asterisks, and wants to confirm it means what she asked.

That string is a cron expression, the five-field schedule format accepted by `CronCreate`, the tool Claude Code uses to schedule tasks in a session. These examples show how to read one:

| Expression | Meaning |
| :- | :- |
| `*/5 * * * *` | Every 5 minutes |
| `0 * * * *` | Every hour on the hour |
| `7 * * * *` | Every hour at 7 minutes past |
| `0 9 * * *` | Every day at 9am local |
| `0 9 * * 1-5` | Weekdays at 9am local |
| `30 14 15 3 *` | March 15 at 2:30pm local |

Her weekday check at nine matches `0 9 * * 1-5`. Local means the time zone of the machine or container running Claude Code.